When a non-interactive Claude Code run needs one approval baseline for the entire session, you don't have to name individual tools in `--allowedTools`. Pick a permission mode instead (`acceptEdits`, `auto`, and `dontAsk` are examples) and give it to `claude -p`, the non-interactive form of the CLI. For a lint cleanup that runs with `acceptEdits` as its baseline, the command is:

```bash
claude -p "Apply the lint fixes" --permission-mode acceptEdits
```

The flag that carries the mode name is `--permission-mode`.